Deferred tools, meaning those defined with `defer_loading: true`, are compatible with prompt caching in the Claude API. When tool search loads one of them partway through a conversation, an existing cache entry is not invalidated. The constraint concerns breakpoint placement: a deferred tool can't also carry `cache_control`, so any breakpoint in the `tools` array has to be set on a tool that isn't deferred.